Status 404, returned for a file upload or download that code in a `limited` cloud sandbox sends to the Claude API, comes with a message that names no cause. This applies to Claude Managed Agents, which is in beta under the header `managed-agents-2026-04-01`. The response is therefore not proof that the file is absent. The next step is to find out which organization owns the API key used for the request. When the owner is another organization, the upload or download belongs outside the sandbox and should be moved there.